**Why did the supplier-quote-request skill ask for my name when I told it which bid to go with?**

The name is a required part of the record. In the claude-for-manufacturing plugin, a buyer's sourcing decision is captured in a selection record, and its `decided_by` field cannot be skipped. The field holds the name the buyer gave, exactly as given, and the contract has the `supplier-quote-request` skill ask for it instead of leaving the field blank. The name travels onward too: when `quote-build` prices an outside-processing line from an awarded bid, it cites `decided_by` along with the supplier, `bid_ref`, `received_at` and `decided_at`.